**I assumed hill-climbing always means pushing the eval score up. Why does `/claude-api hillclimb` ask about my goal before what to change?**

Raising the score is only one use of the loop, which edits a Claude-powered app and re-runs a fixed eval each round. The loop behaves differently for each goal, so the goal is settled first. The choices are:

- Raise the headline metric.
- Cut cost per request, holding the headline metric within noise of baseline.
- Cut latency, with the same hold.
- Move to another model and recover the headline metric on it.

Raising the headline metric is the recommended choice when the eval is new and the score has obvious room. The question lists the metrics and performance fields that your eval actually records.